Aisha leads a backend team whose `CLAUDE.md` says `Don't touch the migrations folder` in capital letters. Claude Code respected it for weeks, then edited a migration once. She is considering adding more exclamation marks.

Stronger wording doesn't change what the file is. `CLAUDE.md` holds guidelines: Claude follows them almost every time, and it is allowed to decide that one doesn't apply. A rule with zero exceptions belongs in configuration that Claude Code, the harness around the model, applies itself. The three options are a hook, a deny rule or a managed setting.

Aisha sorts her file accordingly. `Never read .env` becomes a deny rule, `Always run the formatter after editing` becomes a hook that runs after edits, and `Don't touch the migrations folder` becomes a hook that blocks those edits. `Prefer named exports` has plenty of exceptions, so it stays in `CLAUDE.md`.